**Finance tracks our Cloud KMS keys by label, so I'm nervous about editing one for Claude. What's the safe gcloud command?**

Use `gcloud kms keys update` with `--update-labels`. It adds the organization label that Claude's customer-managed encryption key (CMEK) verification requires, and the labels already on the key stay in place:

```bash
gcloud kms keys update <your-key-name> \
  --project=<your-project-id> \
  --location=<region> \
  --keyring=<your-keyring-name> \
  --update-labels=anthropic-org-<ORGANIZATION_UUID>=true
```

`<ORGANIZATION_UUID>` is your Anthropic organization ID, written in lowercase. The remaining four placeholders are all segments of the key's full resource name:

```text
projects/<your-project-id>/locations/<region>/keyRings/<your-keyring-name>/cryptoKeys/<your-key-name>
```

After labeling, continue with granting Anthropic's service account access to the key.